**Two Linux size limits, and the one an oversized prompt argument hits**

Linux bounds a command line in two ways. One bound, often 2 MB, applies to the arguments plus the environment as a whole, and `getconf ARG_MAX` reports it. The other applies to any one argument and is 32 memory pages, or 128 KB when pages are the usual 4 KB. In a Claude Code self-hosted environment, in public beta for Team and Enterprise plans, a runner's wrapper script that builds an oversized `--append-system-prompt` value runs into the second bound. The session then fails with `Argument list too long`.